A subtitling company's lead developer likes the idea of one tool for everything. If Claude can see a screen and move a mouse, it could edit subtitle files, run conversion scripts and look up place names, all from a single integration.

The idea is partly right. Claude Platform's computer use tool (`computer_toolset_20260801`) subsumes most other tools: Claude receives screenshots of a full desktop and issues mouse and keyboard actions, so it can drive any application a human can. That generality also makes it the slowest option, because Claude typically needs a fresh screenshot after each batch of actions.

Narrower tools are preferred wherever they cover the job. Here the text editor tool can read and modify the files, the bash tool can run commands, and web search can find sources. Computer use is for whatever remains when nothing else fits.